Tomás coordinates research at a hospital and has settled which regulatory route a new device will follow. His next question is whether the study's risk level still needs a separate assessment, and how to write it up.

In the clinical-trial-protocol skill from Anthropic's anthropics/healthcare repository, it does. Step 2A.4 of the research reference, IDE Risk Determination, applies to all device pathways, so it covers PMA, 510(k) and De Novo research alike. It tells Claude to assess whether the device is Significant Risk (SR) or Non-Significant Risk (NSR) per 21 CFR 812.3(m). The outcome matters because it sets which approvals the study needs.

For the write-up, Claude is to document the rationale, cite the specific 21 CFR 812.3(m) criteria, and include a precedent analysis. The skill's output is preliminary and is not an official FDA or IRB determination.